**Q: How far back does Claude 4 support go in the Ruby SDK? I'd also like to know when file handling, running code and MCP showed up.**

All of those trace back to one release. Version 1.1.0 of the Anthropic Ruby SDK, released on 2025-05-22, added Claude 4 models, the Files API, the code execution tool and the MCP connector. It came out one day after the 0.1.0-beta.9 prerelease of 2025-05-21. A Ruby project still on one of the 0.1.0 alpha or beta versions predates this group of additions, so 1.1.0 is the first version to consider for Claude 4 models, the Files API, code execution or the MCP connector.